**Q: How does `${ROOMS_API_KEY}` in `.mcp.json` get resolved? I assumed that if the variable were unset, my MCP server would just receive an empty string.**

It doesn't get an empty string. When a session starts, Claude Code looks at the `env` field of the server's entry in the project's shared `.mcp.json`:

```json
"env": { "ROOMS_API_KEY": "${ROOMS_API_KEY}" }
```

If the environment variable `ROOMS_API_KEY` is set, Claude Code replaces the reference with its value, and the MCP server receives that API key. If the variable isn't set, the server gets the literal text `${ROOMS_API_KEY}` in place of a key. To supply a real value, run `export ROOMS_API_KEY=YOUR_KEY` in your shell before you start `claude`.